**Comparison: self-hosted sandboxes and MCP tunnels**

Anthropic announced two additions to Claude Managed Agents at Code w/ Claude London 2026, both on the Claude Platform. One concerns the place where an agent executes tools. The other concerns the services that an agent reaches, specifically private Model Context Protocol (MCP) servers.

| | Self-hosted sandboxes | MCP tunnels |
|---|---|---|
| Stage at announcement | Public beta | Research preview |
| Purpose | The agent operates in a sandbox the customer controls | The agent connects to MCP servers inside a private network |
| Customer's part | Configuring the environment where tools execute | Deploying a lightweight gateway |

A self-hosted sandbox can sit on the customer's own infrastructure or with a managed provider like Cloudflare, Daytona, Modal or Vercel. Tool execution moves there. The agent loop, the part that handles orchestration, context management and error recovery, remains on Anthropic's infrastructure.

An MCP tunnel keeps the MCP servers unexposed to the public internet. Its gateway makes a single outbound connection, so the arrangement involves no inbound firewall rules and no public endpoints. Traffic is encrypted end to end.

Anthropic presented the two as a pair. In its account, they mean that the environment where an agent executes tools and the services it reaches both run within the established boundaries of the enterprise.